To explore the Zoom API interactively, a developer can open Postman, click Import and supply the address https://www.postman.com/zoom-developer/zoom-developer-api. The Zoom plugin for Claude gives these steps in its OpenAPI reference, part of the rest-api skill in the anthropics/knowledge-work-plugins repository on GitHub. What the import brings in is the Postman collection that Zoom provides for its API.